**Why does Cowork still make the older type for some organizations?**

An IT administrator read that Claude Cowork had moved to a new kind of output. Before telling employees what to expect, he wanted to know whether the change reached every organization or only some.

Some are left out. Anthropic's claude.com changelog says Claude Cowork now makes standard artifacts, the same ones available elsewhere in Claude, but it names three setups under which an organization keeps using live artifacts, Cowork's earlier type:

- customer-managed encryption keys
- zero data retention
- a HIPAA-ready configuration

The three are joined by "or," so any one of them is enough. The administrator's task is to check his organization's setup against that list. If one item applies, he tells staff that they keep using live artifacts in Cowork. If none applies, the move to standard artifacts covers them.